A bulk job that loops over every Claude Enterprise member to update roles or remove accounts should skip the organization's administrators, since the Admin API won't modify or remove them. Pointing the role update (`POST /v1/organizations/users/{user_id}`) at such a person yields a 400, and so does trying to promote someone into their ranks. The place for those role changes is claude.ai organization settings. The protected members can be spotted by their `role` field, which reads `owner`, `membership_admin` or `primary_owner`.